**Listing versions to extend a review past the served build**

`GET /v1/organizations/plugins/{plugin_id}/versions` lists a plugin's version history in the Claude Enterprise Plugins API. A security review calls it whenever `latest_version_id` differs from `served_version_id`, because the plugin's own `reach` and `content_scan` describe just the served version. Any unserved version that meets one of the job's flagging tests is downloaded, in addition to the served version of a flagged plugin, by placing its ID in the path:

```
GET /v1/organizations/plugins/{plugin_id}/versions/{version ID}/content
```